**SAML SSO authorization for Claude Code Projects**

SSO authorization is the GitHub setup step that applies when a GitHub organization enforces SAML single sign-on. It has two parts, in order: sign in to the organization with SSO on GitHub, then reconnect GitHub to Claude. Until both are done, the organization's private repositories are absent from the **New project** dialog and from **Project settings > Environment**. Projects, where Claude coordinates related tasks as parallel threads, are in public beta on Pro, Max, Ultra, Team, and Enterprise plans.